**Custom skills suggested by claude-automation-recommender**

The `claude-automation-recommender` skill in Anthropic's claude-code-setup plugin proposes eight custom Claude Code skills to create, each with an invocation mode. **api-doc**, with an OpenAPI template, suits API routes and can be invoked by both Claude and the user. **project-conventions**, for code style, is Claude-only. Six are user-only: **create-migration** (validation script), **gen-test** (example tests), **new-component** (templates), **pr-check** (checklist), **release-notes** (git context) and **setup-dev** (prereq script, for onboarding).